**Q: What shapes can a measurement take in an Allotrope ASM file? I have single readings, groups of readings and time series.**

The ASM schema overview in the instrument-data-to-allotrope skill (Anthropic's bio-research plugin) describes three data patterns for the Allotrope Simple Model (ASM). A value datum is a simple value with its unit:

```json
{
  "value": 1.5,
  "unit": "mL"
}
```

An aggregate datum is a collection of related values, listed in a `measurement-document` array inside a `measurement-aggregate-document`; the overview's example groups `viable-cell-density` with `viability`. A data cube is multi-dimensional array data, and the overview's example records absorbance against elapsed time.